**How do I authenticate when managing Claude Enterprise members from the SDK or CLI?**

*I'm new to the Admin API and want to script member management for our Claude Enterprise organization. Where does my key go, and do I have to build headers by hand?*

Put your Enterprise Admin API key in the `ANTHROPIC_API_KEY` environment variable. The Anthropic SDK and the `ant` CLI send that key for you, and they also attach the `anthropic-version` header, which every Admin API request must carry. In Python, a client created without arguments is enough:

```python
client = anthropic.Anthropic()

users = client.organization.users.list(limit=20)
```

Headers become your job when you use cURL: pass the key in `x-api-key` and include `anthropic-version` on each request. The key also needs the scope that matches the call, such as `read:members` for listing members.